**Q: eli5 community plugin: slash command plus topic, right?**

Right. Type the slash command `/eli5` and put the topic you want explained directly after it. The plugin's README gives this example:

```
/eli5 how does DNS work
```

Here `/eli5` invokes the plugin and `how does DNS work` is the topic. The plugin responds with an HTML artifact that uses big pictures and very few words, made for a complete beginner to the subject.

The eli5 plugin lives in the GitHub repository anthropics/claude-plugins-community, which is deprecated and will be archived and then deleted. Because plugins installed from that marketplace may stop loading, the repository's README directs users to reinstall them from claude.ai/plugins.